**On call tonight: `session.error` on new sessions, and the only recent change was a model update on the agent that returned no error. Where do I look?**

Check whether your workspace meets the new model's data retention requirement. In Claude Managed Agents (beta), the agent update can succeed without the required retention. The problem shows up afterward, as a `session.error` event when a session calls the model, which matches the timing that you describe.

A clean update response therefore doesn't confirm that the workspace is ready. Before the next model change, verify that the workspace can use the model, has high enough rate limits for it, and meets any retention requirement. Running typical tasks on a copy of the agent with the new model is also part of the preparation.